A client whose request times out or whose connection fails faces a hard question: did the server create the task or not? If the identifier comes from the server, the client has no answer, and it has no safe way to try again without possibly starting the same work twice. That uncertainty is the reason the Tasks proposal for the Model Context Protocol (MCP) rejected server-generated task IDs in favor of IDs made by the client. The proposal is SEP-1686, dated 2025-10-20, a historical record of experimental tasks as shipped in the `2025-11-25` specification.